Sent as a beta header, `managed-agents-2026-04-01` gives a request access to vaults in Claude Managed Agents. A vault is the collection of credentials associated with one end user, registered once and then referenced by ID when a session is created. Vaults are in beta on every model, so the header is required no matter which model the agent runs on. Requests that create, list, archive or delete vaults and their credentials all need it.